**`claude: command not found` right after installing Claude Code**

The error `claude: command not found`, seen immediately after installing Claude Code, means that the installer added `claude` to your PATH but the shell you are in has not picked up the change yet. Open a new terminal, or reload your shell configuration:

```bash
source ~/.zshrc
# or
source ~/.bashrc
```

On Windows, close PowerShell and reopen it.